`output_format` and `messages` have separate jobs in a structured outputs request made with the Anthropic Python SDK. The schema given as `output_format` decides the JSON format of Claude's answer. The user message says what the answer is about. Below, the message to `claude-opus-5-6` reports an invalid email on one request and names no fields, because the `APIResponse` class already lists them.

```python
from pydantic import BaseModel

client = Anthropic()


class Payload(BaseModel):
    message: str


class APIResponse(BaseModel):
    status: str
    data: Payload


response = client.messages.parse(
    model="claude-opus-5-6",
    max_tokens=1024,
    output_format=APIResponse,
    messages=[
        {
            "role": "user",
            "content": "Write an API response: request req_2abc3def has an invalid email.",
        }
    ],
)
```